**Q: Are tool results in Claude Managed Agents plain text only? And how do I flag a failure?**

They aren't limited to text. The Managed Agents beta has two result events, both sent through `POST /v1/sessions/{session_id}/events` on the Claude API: `user.custom_tool_result` for custom tools, and `user.tool_result` for agent-toolset tools, which is valid only on `self_hosted` environments. Each takes an optional `content` array whose items can be text, image, document or search result blocks. Each also takes an optional `is_error` boolean that marks whether the tool execution resulted in an error. A failed custom tool call can be reported this way:

```json
{
  "events": [
    {
      "type": "user.custom_tool_result",
      "custom_tool_use_id": "<id of the agent.custom_tool_use event>",
      "is_error": true
    }
  ]
}
```